`client.beta.organization.ip_allowlist.update()` is the Python SDK form of `POST /v1/organizations/ip_allowlist` in the Claude Admin API (beta). It takes two required arguments: `ip_ranges`, every range the list should hold, and `ip_ranges_version`, taken from an earlier read.

```python
import anthropic

client = anthropic.Anthropic()
current = client.beta.organization.ip_allowlist.retrieve()
allowlist = client.beta.organization.ip_allowlist.update(
    ip_ranges=["198.51.100.0/24", "203.0.113.0/24", "2001:db8::/48"],
    ip_ranges_version=current.ip_ranges_version,
)
```

The call replaces the entire list. Omitted ranges are removed, so a single request can block the organization's users and other systems.